Pointing to the exact sentence or phrase that sounds off-brand, and giving the reason, is what Claude is told to do when it compares copy with a brand's defined voice attributes. The same check weighs whether the tone fits the audience and type of content, and looks for changes of voice that feel inconsistent. This is the Voice and Tone dimension of `brand-review`, a skill in Anthropic's Marketing plugin, and it applies when brand guidelines are configured.